**Q: Go SDK, Claude Managed Agents session tool runner. What limits should I design my custom tools around?**

Three behaviors matter, and they hold for the runner in Python and TypeScript too.

- **Time.** Each call gets 325 seconds. In Go, `ToolTimeout` changes that figure.
- **Concurrency.** The runner executes one call at a time. If the session uses async tools or subagents and your tools can overlap, raise `max_concurrent_calls`.
- **Repeats.** If your process dies while a tool is running, that tool runs again. Write every tool so that a second execution of the same call is safe, for instance by checking whether the work was already done before doing it.